Microsoft Purview sensitivity labels, the file classifications that Anthropic's Compliance API reports in beta for Claude Enterprise organizations, are missing for some content that reaches Claude only as text. Examples include:

- Text that comes from Claude connectors.
- Word and PowerPoint files in a project on claude.ai.
- Word and PowerPoint files in a chat where code execution is off.

For such content, file metadata, chat messages, and the Activity Feed's upload activities show no labels.